**Letting editor sessions use the browser**

Chloe builds front-end pages in VS Code and wants Claude to check her layouts in Chrome from the same editor session where it writes the code. She would like that browser connection to be ready without setting it up again for each session, but she does not want Claude clicking around unannounced.

Claude in Chrome is the feature for browser work, and its "Enabled by default" switch is the control she needs. Claude Code 2.1.287 (October 1, 2026) changed that switch in VS Code so that it also connects the editor's own sessions. Chloe turns on "Enabled by default", and her VS Code sessions are connected as well.

Her second wish is covered too. The editor's sessions still ask before browser actions, so the switch connects them without removing that step.